**Q: What do "regulatory footprint," "risk posture" and "use case registry" actually hold in the ai-governance-legal plugin?**

All three are parts of the practice profile, the saved configuration used by the AI Governance plugin (`ai-governance-legal`) in Anthropic's claude-for-legal repository. The regulatory footprint records which rules are in scope for you: the EU AI Act, state AI laws and sector regulators. Risk posture takes one of three settings, conservative, middle or aggressive, and the setting affects triage and AI impact assessment output. The use case registry sorts entries into approved, conditional and never, and keeps the conditions attached to each entry. You can view and change any of them with `/ai-governance-legal:customize`.